**`BetaToolParam`, `BetaMessageParam` and `BetaToolResultBlockParam`**

These three beta types from the Anthropic Python SDK annotate the data in Anthropic's example of reminding a quiet Claude agent to send progress updates. `list[BetaToolParam]` types `tools`, `list[BetaMessageParam]` types `messages`, and `list[BetaToolResultBlockParam]` types the tool results gathered on each step. The data goes to `client.beta.messages.create`, called with `model="claude-opus-5-6"` and `max_tokens=16000`.

```python
messages: list[BetaMessageParam] = [
    {"role": "user", "content": "Find out why app.py fails at startup."}
]
results: list[BetaToolResultBlockParam] = []
```